Some jobs require an AI tool to open and save files on a computer, draw on connected work apps, and carry a task through several steps for the person who asked. The version of Claude that does these three things is called Claude Cowork. Anthropic's product guide defines Claude Cowork by that combination of file reading and writing, use of connected work apps, and multi-step tasks run on the user's behalf.